**Q: Pine Labs Payments Assistant is a developer tool, right? I work in finance and assumed it wasn't meant for me.**

It is meant for you too. The Claude marketplace listing for Pine Labs Payments Assistant names three audiences: merchants, finance and operations teams, and developers integrating Pine Labs. Someone in finance or operations can use it to ask Claude about orders, refunds, settlements, subscriptions and success rates in plain language. A developer can use the same plugin to generate Pine Labs checkout integration code and pull API reference material. Developers are therefore one group among three, and much of the plugin is about reading payments data from a Pine Labs merchant account.